A month after her nonprofit adopted Claude Cowork on a Team plan, Lena searches the organization's log system for Cowork activity and finds nothing. She had assumed usage records would show up once people started working, and she wonders whether a firewall dropped them.

The likelier cause is that nothing was ever sent. Claude Cowork can stream events through OpenTelemetry monitoring, a feature of Team and Enterprise plans, but the export happens only after an admin configures an OTLP endpoint, the URL of the organization's OpenTelemetry collector. By default no data flows at all. To start the stream, an admin opens **Organization settings > Cowork**, enters the endpoint, picks the protocol (HTTP/JSON or HTTP/protobuf), adds any authentication headers, and saves. Events begin reaching the collector immediately.